A security team may want changes on the Security posture page to appear in its SIEM, the system where it gathers security events, or in other security tools it uses. Anthropic supports getting those changes there programmatically. The route is the Claude Compliance API, the same API that teams use to audit activity and send events to downstream tooling.